**Doesn't the idle webhook mean the agent finished?**

*We mark a job complete whenever `session.status_idled` arrives from Claude Managed Agents. Some "complete" jobs turn out to be half done. What are we misreading?*

That webhook reports only that the session went idle. In the Managed Agents beta, `session.status_idled` fires each time a session goes idle, for any reason, and waiting for an approval is one of those reasons. It isn't a completion signal.

The explanation is in the session's events. After a delivery, list the events and filter on the type `session.status_idle` to learn why the session idled. Watch the spelling, because the two names differ by one letter: the webhook ends in `idled`, and the event type you filter on ends in `idle`.